**Q: Foundry is Foundry, right? I assumed the hosting option has no effect on which Claude models can use a task budget.**

Hosting matters a lot here. Microsoft Foundry hosted on Anthropic lists 14 models for task budgets (beta), while Microsoft Foundry hosted on Azure lists six.

Both support Claude Opus 5.5, Claude Opus 5, Claude Opus 4.8, Claude Sonnet 5.6, Claude Sonnet 5.5 and Claude Haiku 5.5. The Anthropic-hosted option adds eight more: Claude Fable 5.2, 5.1 and 5, Claude Mythos 5.2, 5.1 and 5, Claude Opus 5.6 and Claude Opus 4.7. Find out which hosting your deployment uses before choosing a model. The feature itself is an advisory token budget for an agentic loop, set in `output_config.task_budget` on the Messages API with the beta header `task-budgets-2026-03-13`.